**Q: Where do the Claude Cookbooks maintainers send people for help, and is there a link for checking API status?**

Three places are listed, and one of them is for API status. Under "Getting Help," the issue guidelines of the Claude Cookbooks repository (anthropics/claude-cookbooks, file `.github/ISSUE_GUIDELINES.md`) give these addresses:

- **Documentation**: docs.claude.com
- **Discord**: anthropic.com/discord
- **API Status**: status.anthropic.com

The last one is the link you asked about. Elsewhere in the same guidelines, docs.claude.com is named as the first stop for API/SDK questions, and Discord is named as the place for general help and for faster community responses.